**Finding plugin updates in the Claude Compliance API**

When a plugin is updated, the event shows up among the compliance activities that the Claude Compliance API lists at `GET /v1/compliance/activities`. Two plugin fields may accompany the record, `plugin_id` and `plugin_name`, and each of them can be missing or set to null. To pick these records out, match on the `type` value `claude_plugin_updated`, or pass that value in the `activity_types[]` query parameter.